**One row, one call: keeping Claude app eval results consistent**

A result row in an eval of a Claude-powered application is trustworthy when its parts describe a single event. The transcript, `usage`, cost and grade for a case should all come from the same model call. This requirement shows up in three design decisions.

The first is the storage layout. New evals default to `.claude/hillclimb/<flow>/baseline/`, and a hillclimb loop run afterward places `v1/`, `v2/` and later directories beside it under the same parent. The default is optional. A developer who prefers an existing layout may keep it, provided every case still holds its full transcript, `usage`, cost and grade from one call.

The second is restarting after a crash. Resume should be idempotent at the `(case, rep)` key, where a rep is one repetition of a case. The runner skips precisely the keys already written. Done this way, a restart never yields a duplicate-rep row in which the score belongs to one call and the transcript to another.

The third is re-running a failed case. Once two attempts exist, the runner needs an explicit rule for which attempt's grade, transcript and usage are recorded. Consider a case that fails on its first attempt and passes on its second. Under the recommended default, strict scoring per attempt, that case is a fail. A team may deliberately choose a different rule. Cost is handled separately from scoring: both attempts are counted in it.